The `pia-generation` skill in the privacy-legal plugin of anthropics/claude-for-legal scans the outputs folder before writing a new Privacy Impact Assessment (PIA). It looks for earlier work on the same feature, processing activity or counterparty. Prior `use-case-triage` results supply a risk rating, mandatory conditions and concerns, which serve as the PIA's entry point. Earlier `pia-generation` outputs cover the same or an overlapping activity. Prior `dpa-review` outputs for in-scope vendors inform subprocessor, cross-border and retention risk. Whatever prior output is found gets cited in the new PIA.